The Stripe connector for Claude lists 11 tools in the Claude marketplace. They are defined by the Stripe Model Context Protocol (MCP) server, which AI agents can use to interact with the Stripe API and search Stripe's knowledge base. In the order that the listing gives them, the tools are:

```
stripe_implementation_planner
send_stripe_mcp_feedback
search_stripe_documentation
stripe_api_search
stripe_api_details
stripe_api_read
stripe_api_write
get_balance_summary
stripe_analytics
list_available_accounts_or_orgs
manage_stripe_accounts
```